**I'm adding input validation before sending project tag values to the Claude Admin API. What should the validator reject?**

For the beta project tag endpoints, reject a value in any of these cases:

* It's empty or longer than 256 characters. The allowed length is 1–256.
* It begins or ends with whitespace.
* It begins with `anthropic:` in any capitalization, so `Anthropic:ops` fails too.
* It contains a tab, a line break, or another control character.
* It contains an invisible character, such as a zero-width space or the joiner inside a combined emoji.

Don't be stricter than needed about punctuation. Spaces and commas are allowed inside a value, which makes `Sales, West` valid. The same text with a trailing space would break the whitespace rule.